**The Claude-Agent address list**

`Claude-Agent` is the entry at https://claude.com/.well-known/sail under which the IP addresses of Claude's hosted browser are listed. The hosted browser uses those addresses for its traffic. They can change over time, unlike Anthropic's fixed outbound ranges, so a copy of the `Claude-Agent` list taken at one point may not match the published list later on.